**Q: My include isn't being applied, but the check run shows no skipped includes, so I assume the line is fine. The file is `review-api.md` and I wrote `@Review-API.md`. What else could it be?**

The line is the cause. In Claude Code's Code Review, an `@` include line in the root `REVIEW.md` has to match the file name exactly, case included, so write `@review-api.md`. The name also can't contain spaces.

A silent check run doesn't prove that the include worked. When the name on the line matches no file beside `REVIEW.md`, the line simply stays in `REVIEW.md` as plain text, and the check run doesn't report it as a skipped include. Compare the spelling character by character, and confirm that `REVIEW.md` is read from a protected branch, which includes require.